**`claude-haiku-5-5`: role and price**

`claude-haiku-5-5` is the Claude Haiku model priced at $0.10 per 1M input tokens and $0.50 per 1M output tokens on the Claude API. Use it only for simple, speed-critical tasks; `claude-opus-5-6` remains the default for most work. Classifying text as positive or negative is a fitting job, shown here in the Anthropic Python SDK with `max_tokens=1024` and low effort:

```python
simple_response = client.messages.create(
    model="claude-haiku-5-5",  # $0.10/$0.50 per 1M tokens
    max_tokens=1024,
    output_config={"effort": "low"},
    messages=[{"role": "user", "content": "Classify this as positive or negative"}]
)
```